An audit trail, an RFC 3161 timestamp, a server signature and a public verification link accompany each document that finishes the signing process in RIA Sign. These come with the certificate page that a completed document gets. RIA Sign is a plugin in the Claude marketplace whose signers receive their requests on WhatsApp.